A Windows changelog URL was what the `CHANGELOG.md` of the Zoom Meeting SDK Unreal package pointed to, even though the package itself was for Unreal Engine. This mismatch was recorded as a packaging inconsistency, describing the state of the file when it was observed. The note is one of the contradiction and drift notes in the Unreal Meeting SDK versioning reference, `versioning-and-compatibility.md`, of the partner-built Zoom plugin for Claude.